**Q: I'd love something short to give new clinic students on their first day. Does the legal-clinic plugin make a handout like that?**

It does. Running `/ramp --card` in the legal-clinic plugin from Anthropic's claude-for-legal repository generates a printable, one-page student reference card meant to be handed out on day one. `/ramp` is the plugin's student onboarding skill, and the `--card` option produces the card:

```
/legal-clinic:ramp --card
```

The card has four parts: a condensed table of the commands students use, what Claude can and can't help with, the verification habits taught in the walkthrough, and who to ask when stuck. That last item is the professor's name, taken from CLAUDE.md, the clinic's configuration file.